**When Claude asks for three tools at once, how is each result tied to the right request? I'm writing my MCP client in Kotlin.**

By ID. Each `tool_use` block, which is Claude's request to run a tool, has an `id`, and each result you send back must name the block it answers. The Kotlin MCP client tutorial (protocol version 2025-11-25, model `claude-haiku-5-5`) sets it with `toolUseId`:

```kotlin
ContentBlockParam.ofToolResult(
    ToolResultBlockParam.builder()
        .toolUseId(toolUse.id())
        .content(result.content.filterIsInstance<TextContent>().joinToString("\n") { it.text })
        .apply { if (result.isError == true) isError(true) }
        .build(),
)
```

`toolUse` is the `ToolUseBlock` being answered, and `result` is the value returned by `mcp.callTool` for it. One such block is built per requested tool. Carrying the ID on every result keeps the conversation valid for the next call to Claude.